`CreateSkill`, `ListSkills` and `DeleteSkill` each authorize one skills route on Claude Platform on AWS: `POST /v1/skills`, `GET /v1/skills` and `DELETE /v1/skills/{id}`, in that order. A fourth IAM action, `GetSkill`, spans four routes: `GET /v1/skills/{id}`, `GET /v1/skills/{id}/versions`, `GET /v1/skills/{id}/versions/{version}` and `GET /v1/skills/{id}/versions/{version}/content`. They all use the `aws-external-anthropic` prefix, and CloudTrail classifies them as Data events.